Before running any setup command, technical writer Owen wants to read the instructions the example agent will follow. He also wonders whether the command creates things without asking him first.

Both answers are in how `ant apply` works in the self-hosted Docker demo of Anthropic's claude-quickstarts repository. The agent is defined in `agents/sandbox-demo.md`. That file has two parts: its frontmatter is the agent's configuration, and its prose is the system prompt, so the text Owen wants is the body of the Markdown file. The environment comes from a second file, `environments/self-hosted.yaml`, which declares it self-hosted with `config: {type: self_hosted}`.

```sh
ant apply .
```

Run from the demo directory, the command reads both files and shows the plan. It creates the agent and the environment once Owen approves, which gives him the chance to review the plan first.